**Returning to a named session in another worktree**

A developer with several git worktrees of one repository may have named a Claude Code session `auth-refactor` in one worktree and now be sitting in a different one. Giving the exact name is enough to reopen that conversation straight away, because Claude Code resolves names across the current repository together with its worktrees. From a shell the command is `claude --resume <name>`, and from within a running session it is `/resume <name>`.